**Q: Slack showed me "Your Claude connection expired" a while ago and I ignored it. Now the link in it has expired too. Is the button useless at this point?**

No, it's still worth pressing. That message comes from Claude in Slack through Claude Tag, and it carries a Reconnect Claude account button. Claude Code 2.1.334, released December 1, 2026, improved the message so that pressing Reconnect Claude account after its link expired could also get you a private reply with a new link. Press the button on the old message, then look in Slack for a private reply and use the fresh link that it contains.